**My dashboard counts `design_project_viewed` events to track who opens our Claude Design projects. It shows old entries but nothing new. Is my filter broken?**

The filter is probably fine, because that activity type is retired. The Compliance API no longer records reads of Claude Design project content, so `GET /v1/compliance/activities` has no new `design_project_viewed` events to return. While the type was active, each event recorded a read of a project's content and named the reader as the `actor`. Events for reads from that period may still appear in your feed, which accounts for the older entries. An absence of recent events tells you nothing about whether a project has been opened lately.